**A long report stops partway**

Priya's PHP job asks Claude for lengthy market reports. Some replies stop at a limit before the end, so her script pastes the partial text into a new prompt and asks Claude to carry on. She would also like a say in how long the server keeps working on each request.

Version 1.25.0 of the Anthropic PHP SDK (2026-12-22) added support for both needs. Resumption continues a response that stopped at a limit. To use it, Priya sends the `resumption-2026-10-08` beta and enables `resumption`. The second addition, `server_timeout_minutes`, sets how long the server works on a request.

The same release changed the beta types: `stop_details` became a union, so her code has to check its type before it reads a refusal's fields.